Saving a plugin version's archive to a local file in Python means opening a streaming download and pointing it at a path. For a Claude Enterprise organization using the Plugins API, supply a real `pluginver_` ID (not `latest`) together with the plugin ID, and build the file name from both IDs. The SDK pieces involved are `with_streaming_response.download` on the versions resource and `stream_to_file` on the response it yields:

```python
client = anthropic.Anthropic()

plugin_id = "plugin_01Hq3vX8kZcN2mB7pR4tY9wL"
version_id = "pluginver_01Km7tL4pR9xF5sU2zV3jP6q"

with client.organization.plugins.versions.with_streaming_response.download(
    version_id, plugin_id=plugin_id
) as response:
    response.stream_to_file(f"{plugin_id}_{version_id}.zip")
```